**One request for both "what" and "from where"**

Someone reviewing Claude in Slack usually wants two answers about a channel: which model, instructions or guest policy is in effect, and which level decided it. A second call isn't needed. Read the channel through the Claude Tag API with `include_inherited` set to `true`, then look up the same key twice. Under `settings` you find the applied value. Under `sources` you find its origin, which is the channel itself, the workspace, the organization-wide Slack defaults from claude.ai, or the built-in value. The API is in beta and limited to Claude Enterprise organizations.